Automatic availability is what the installation instructions promise for the pull request review command `/code-review`: anyone using Claude Code has the command, according to the README of the plugin that supplies it. That README also says the plugin is included in the Claude Code repository. The plugin in question is Anthropic's Code Review Plugin.